If a linking form names one account while the browser's session belongs to another, your server should go no further. When they match, keep four things server-side for the duration of the attempt: the account ID from the session, plus the request's `state`, `nonce` and code verifier. Remove them as soon as the attempt ends, whether it ended in a link or an error, which prevents reuse. These are the stored-value rules for a logged-in user who adds Claude through the Sign in with Claude beta.